The Optimized level, fourth and highest in the example maturity model of Anthropic's code modernization playbook, makes modernization a continuous background activity. The examples given are removing dead code, optimizing queries and refactoring to modern frameworks. As the playbook describes this level, AI automatically generates compliance updates when regulations change, and humans focus on strategy while AI handles routine transformations.